**Q: Isn't a Claude user's `sub` the same everywhere? I want to key accounts on it across two OAuth apps we own.**

That belief is mistaken. With signing in with Claude (beta), `sub`, the user identifier, is specific to the app: each OAuth app receives a different value for the same person. Someone who signs in through your first app and later through your second arrives with two different identifiers, and that can leave them with two accounts in your product.

Keep sign-in on one production app for the life of your integration. If the second app was meant to cover a connector with its own callback address, add that redirect URI to the existing app on its **Settings** tab in the Claude Console.